**Sessions that a project's session starts for a user**

In Claude's new projects experience, a session within a project can start another session for a user. A Claude Enterprise reviewer who lists that project's remote sessions through the Claude Compliance API will not see such a session in the results, unless it is a thread on a user's machine. Comparing against the project's count won't expose the omission, because `chats_count` skips these sessions just as the `project_ids[]` filter does.